# Exercise: complete the content-block loop in four Anthropic SDKs

A reply from the Claude Messages API carries its content as a list of content blocks, each with a type. To print Claude's words, a program walks that list, picks out the text blocks, and reads their text. In every task below, `message` is the value returned by the SDK's call to create a message.

**Tasks**
1. In Python, which property holds the blocks, and which comparison finds text?
2. In TypeScript, what does the same loop look like?
3. In C#, which method both tests a block and hands back its text form?
4. In Go, how is a block converted to a text block?

**Answer 1.** The blocks are in `message.content`, and the test compares `block.type` with `"text"`.

```python
for block in message.content:
    if block.type == "text":
        print(block.text)
```

**Answer 2.** TypeScript uses `for...of` and strict equality on the same property names.

```typescript
for (const block of message.content) {
  if (block.type === "text") {
    console.log(block.text);
  }
}
```

**Answer 3.** The method is `TryPickText`. When it returns true, the `out` variable exposes `Text`.

```csharp
foreach (var block in message.Content)
{
    if (block.TryPickText(out var textBlock))
    {
        Console.WriteLine(textBlock.Text);
    }
}
```

**Answer 4.** Call `AsAny()` and apply a type assertion to `anthropic.TextBlock`, then use `Text` when `ok` is true.

```go
for _, block := range message.Content {
	if textBlock, ok := block.AsAny().(anthropic.TextBlock); ok {
		fmt.Println(textBlock.Text)
	}
}
```

Python and TypeScript read the text from the original `block` after comparing its type string. C# and Go obtain a second variable, `textBlock`, and they capitalize `Content` and `Text`.